A property management agent built on the Claude API reads tenant emails with one tool while waiting for an owner to authorize a repair. The email tool returns the bare message body, with nothing marking who wrote it, and some tenants write things like "the owner says go ahead."

With async tools, a pending call's result comes later, and text in another tool's output can look like that result. One practice that lowers the risk is saying where third-party text came from. The application's code adds this statement to the result that passes on the text.

For the email tool, the `tool_result` content can state that the text is the body of an email from an outside sender. Labeling doesn't remove the risk, so the repair order function should still check the company's own record of the owner's authorization.